**Pointing Claude to the right page of a PDF**

To direct Claude to a particular page in a PDF you've uploaded, ignore the number printed on the page and read the one in your viewer instead. For example, a table might sit on a page printed as 40 that the viewer counts as 46, in which case the request should say 46. The viewer's count, the PDF page number, is the reference to give Claude.